**Worked example: budgeting a Canva batch with canva-creator**

Suppose a business owner using the canva-creator skill, from Anthropic's small-business plugin, has 8 Canva-bound rows, meaning 8 items that need a Canva design. Some are Instagram feed posts and some are email headers. The skill's format guidance exports all channels as PNG: 1080×1080 (square) for the Instagram feed and 600×200 for email headers. Instagram stories and Reels covers would use 1080×1920, and Facebook feed posts 1200×630.

Before generating, the skill applies a pre-flight budget formula:

```
total_designs = (Canva-bound rows) × (candidates per row, default 3)
total_api_calls ≈ total_designs × 5
generation_time ≈ (total_designs / 12) minutes
```

With the default of 3 candidates, 8 rows give 24 designs, about 120 API calls and about 2 minutes of generation.

The multiplier of 5 comes from the reference's cost estimate per design: 1 `POST /autofills`, 1 `POST /exports` and about 3 polling rounds. The 120 calls cannot all be sent in a single minute, because the reference gives Canva's hard limit as 100 requests per minute per token, with about 15-20 designs per minute as a safe ceiling. The divisor of 12 reflects the pacing used by the skill's Stage 3: 3 candidates per row, one row at a time, 30 seconds between rows, which the reference puts at 12 designs per minute. Polling stays at every 3-5 seconds, since faster polling burns quota without speeding up completion.

If row 4 returns `RATE_LIMIT_EXCEEDED` for the first time in the session, Claude waits 60 seconds and retries that one candidate. A second hit in the same session, or any `quota_exceeded` or daily-cap error, ends generation without a retry. Claude reports progress and offers three choices: 1 candidate per remaining row, a pause with resumption in 60 minutes, or moving on to captions with the designs already made.